Interruptions are likely enough when improving a Claude-powered app against a fixed eval takes several rounds, and sometimes several sessions, so eval hill-climbing writes everything down. The starting run goes in `baseline/`. Later rounds get one folder apiece, named `v1/`, `v2/` and onward. Score history sits in `trajectory/`, and `_state.json`, `metrics.md` and `narrative.md` sit at the top level. The loop can resume from these files, and the user can browse what was tried. Together they form the default tree under `.claude/hillclimb/<flow>/`.